# Troubleshooting: an Agent Skill does not work in VS Code's Copilot Chat

This entry covers Agent Skills (folders that hold a `SKILL.md` file of instructions for an agent) used in VS Code with GitHub Copilot. The example is `roll-dice`, a skill that has the agent produce a die roll by running a terminal command.

**Symptom: it is unclear whether VS Code found the skill.**
With **Agent** mode selected in the mode dropdown at the bottom of the Copilot Chat panel, type `/skills`. The command lists the available skills, and `roll-dice` should be among them.

**Symptom: `roll-dice` is missing from the `/skills` list.**
Check the location of the file. The default directory in which VS Code looks for skills is `.agents/skills/`, so the file belongs at this path, relative to the project root:

```
.agents/skills/roll-dice/SKILL.md
```

While the file is open, look at the frontmatter as well. The `name` field is the skill's short identifier, and it must match the folder name. A folder called `roll-dice` requires `name: roll-dice`.

**Symptom: the agent pauses and asks for permission.**
After a request such as "Roll a d20", the agent may ask before it runs a terminal command. This is expected. Allow the command, and the agent runs it and reports a number between 1 and 20.

**Symptom: the agent answers without running any command.**
Tool-use reliability varies across models. Some follow skill instructions and run commands consistently, while others may attempt to answer on their own. When the reply arrives with no terminal command behind it, try selecting a different model from the model dropdown and ask again.